**Q: I've got an Admin API key for our org, so that should be enough to update a service account through the Claude API, right?**

No. Admin API keys are not accepted by the Claude API's Update Service Account endpoint (`POST /v1/organizations/service_accounts/{service_account_id}`). The endpoint requires an OAuth access token carrying the `org:admin` scope, and there are two ways to get one. The first is to log in with the scope requested:

```bash
ant auth login --scope org:admin
```

The second is a workload identity federation rule. One further condition applies to a particular change: setting `organization_role` to `admin` may call for an interactive credential, meaning a user OAuth token or a Console session.